**Q: I came across a Claude plugin called Engineering Spikes. Did Anthropic build it?**

It wasn't built by Anthropic. Engineering Spikes is listed among the plugins in the Claude marketplace on claude.com, and the listing credits its maker as Lex from SigmaStudioz. The same listing carries the label "Anthropic verified," which may be where the impression comes from, but the authorship line reads "Made by Lex from SigmaStudioz." So there are two separate details to keep straight: the maker of Engineering Spikes is Lex from SigmaStudioz, and the marketplace marks the plugin as "Anthropic verified."